A developer's defect-scanning product must comb through codebases too big for one context window. Today it splits the code into parts and runs one session of its strongest chosen model per part, which is costly.

The orchestrator strategy fits: one model delegates the parts to subagents running on the next model down. It is built with multiagent orchestration in Claude Managed Agents, where the orchestrator agent and its subagents each get their own model.

On work larger than one context window, Anthropic measured about a third less cost than the orchestrator's model alone at its default effort, with no measurable quality loss and up to 25 subagents at a time. The defect-search case paired Claude Opus 5.5 with Claude Sonnet 5.5 subagents, against one Claude Opus 5.5 session per part.

That result covers oversized work. On routine work, measure accuracy and cost first.